The local validation suite of the anthropics/claude-cookbooks repository is two commands, each run through the uv package manager:

```bash
# Check all notebooks
uv run python scripts/validate_notebooks.py

# Run pre-commit on all files
uv run pre-commit run --all-files
```

The first executes the script `scripts/validate_notebooks.py`, which checks every notebook. The second runs pre-commit across all files. In Claude Cookbooks the pre-commit hooks format code with ruff, a Python linter and formatter, and validate notebook structure.